**How do I prove caching works before launch? My Claude API app has no production traffic, so there are no usage numbers to look at.**

Generate the numbers yourself with a cache probe. It is a throwaway script, written for your project's own stack, that tests whether Claude API prompt caching is working when no usage history exists. Pick one request that represents what the app really sends, send it twice with byte-identical content, and compare the usage on the two responses. If caching works, the second response reports tokens in `cache_read_input_tokens`. Caching is verified from usage figures, and reading the code is no substitute. Both calls are real and billed, and they may execute your tools, so aim the probe at a scratch environment if those tools change state.